**I'm new to running our Claude Enterprise account, and my manager asked how much of our usage is Claude doing tasks instead of just talking. Is there a ready-made chart for that?**

Yes. Open the Analytics dashboard in your Claude Enterprise account and go to the Overview page, where you will find a chart called "How agentic is their work?". The chart is in beta. Agentic work means Claude runs code or works with files and returns finished work for someone to review, as opposed to the back-and-forth of chat. The chart shows how agentic the work is across your organization, and it gives you a wider view across products. Owners and the Primary Owner can access all analytics.